If you already operate a Kubernetes cluster and want Claude Managed Agents sessions (beta) to run there, Anthropic supplies both a chart and the images it runs. After installation, a dispatcher keeps polling the environment's work queue, and each session gets a pod that no other session uses. The environment key stays with that dispatcher and with nothing else in the deployment. The Helm chart to install is named `cma-sandboxes`.